**Q: Analyst moved to engineering. Legacy Claude Enterprise plan, she's on Chat. How do I get her Claude Code?**

On a legacy Enterprise plan with Chat and Chat + Claude Code seats, Admins and above can move people between the two types within the existing allocation:

1. Go to Organization settings > Members.
2. Find her in the list.
3. Open the dropdown under **Tier**.
4. Select "Chat + Claude Code."

She gains Claude Code access with the change. If every Chat + Claude Code seat is already assigned, you'll be prompted to purchase one. The reverse move uses the same dropdown, and anyone switched from Chat + Claude Code to "Chat" loses Claude Code access.